Short on time before a client call, a solo patent litigator pastes in only the main claim and says "chart the independents for now". He worries that the narrower claims will be forgotten. The `/claim-chart` skill in Anthropic's litigation-legal plugin allows this request: when the user gives only the independent claim and asks for that, Claude leaves the dependents out. It must name them explicitly, though, in this form:

"Asserted dependents [X, Y, Z] not charted in this run — request: rerun with `--include-dependents` or paste the dependent claim text"

The skill's instruction is that dependents are not to be skipped silently. Had he supplied a list of asserted claims that included dependents, the chart would have had to contain rows for each of them.